Halfway through a quarter, an IT administrator is asked who on staff is using the agency's AI allowance and which models account for it. He also worries about learning too late that the prepaid amount is nearly gone.

Claude for Government covers both concerns, according to Anthropic's July 7, 2026 announcement of Claude Code and Claude Cowork in public beta for government. Administrators can track usage per user and per model in the admin console, so he can look up both breakdowns there. For the second worry, automatic burndown alerts warn administrators before the balance runs low. The balance matters because Claude for Government usage is purchased in fixed increments with a hard not-to-exceed cap. The alerts are automatic, which means the warning doesn't depend on him remembering to check the console.